A nightly Python check at a public radio station is meant to confirm that a Claude setup is still linked to the producers' Slack channel. The developer has both identifiers saved but isn't sure how to pass them.

The link is a Bundle target in the Claude Tag API (beta, Claude Enterprise organizations only): a record of one Bundle attached to one Slack channel or workspace. Reading it takes both IDs. In the Python SDK, the target ID goes in as the positional argument and the Bundle's ID goes in as `bundle_id`:

```python
client = anthropic.Anthropic()

target = client.beta.organization.claude_tag.bundles.targets.retrieve(
    "btgt_011CZkZpBv9yQd6wKhAr8MnU1CZkZwPd5fSj8tMxUr3ZcH",
    bundle_id="capp_011CZkZjLP1cWxj5EtMmdgbq",
)

print(target.type)
```

The first value must be the opaque target ID, never the Slack channel's own ID. The Bundle ID has to come from the station's records or another source, since a target doesn't hold it.